Devin is a freelance IT consultant who looks after Claude access for several clients: a dental supplier, a design studio and a regional bank. He wrote a cleanup tool that removes unused access groups for the bank, and he hopes to offer it to the other two clients.

His first check is which clients are Claude Enterprise organizations. The tool relies on the RBAC Groups API (RBAC means role-based access control), found in the beta part of the Claude API, and that API is available to Claude Enterprise organizations only. The restriction covers the Delete RBAC Group endpoint that his tool calls, `DELETE /v1/organizations/rbac_groups/{rbac_group_id}`. A client without a Claude Enterprise organization cannot use it. Even for Enterprise clients, groups provisioned by an identity provider (source type `"scim"`) cannot be deleted via the API while a directory is connected.